**I'm designing a table for Claude Code Analytics API data. Is email plus date a safe unique key?**

No, that key would collide. In the Claude Code Analytics API, an actor (a user or an API key) can have several records for the same day. There is one record for each combination of four values: `terminal_type`, `customer_type`, `subscription_type` and `is_remote`.

For example, a developer who uses Claude Code in both `vscode` and `tmux` on one date has two `terminal_type` values, which puts the usage in separate records. Include all four fields in your key next to the actor and the date. Email also won't identify every actor, because API key actors carry an `api_key_name` rather than an `email_address`. For an actor's daily totals, add up its records.